An Owner of a Claude Team or Enterprise organization may want a plugin hidden from members, offered for them to install by choice, installed for them automatically, or kept on with no way to disable it. One setting covers all four outcomes, and it is the plugin's availability. In **Organization settings** it goes by three names depending on where you look. In the table of plugins it reads **Audience**, for a user group it reads **Group access…**, and in the menu on the plugin's row it reads **Default access**.